**Q: How do Zoom's `chat:write:admin` and `chat:write` differ? The descriptions look identical.**

Both classic OAuth scopes read "Manage Chat Message Info", so the difference is in the API lists. As recorded in the Zoom plugin's scopes reference in Anthropic's knowledge-work-plugins repository, `chat:write:admin` covers custom emojis and shared space management: creating and deleting a space, updating its settings, adding or removing members, promoting or demoting administrators and transferring ownership.

Four APIs listed under `chat:write` are absent from the admin scope: Delete a chat file, Move shared space channels, List pinned history messages of channel and Perform operations on the message of channel. That leaves `chat:write:admin` with 15 associated APIs against 19 for `chat:write`.